**Q: I never know how to phrase things for these assistants. What would I actually type to Claude to get summaries, drafts or meeting prep out of Superhuman Mail?**

The sample requests on the Superhuman Mail listing in the Claude marketplace are ordinary sentences. Three of them match what you're after:

- To summarize your emails: "every morning, summarize all tech newsletters I received this week"
- To draft emails in your voice and tone: "draft an email introducing myself to the new team"
- To prepare for your day: "what do I need to prepare for tomorrow's meetings?"

None of these examples names a tool. Each states the task in plain language for Superhuman Mail, a plugin that works across Gmail, Outlook and Google Calendar.